The team behind a language-tutoring app uses Claude Models on Google Cloud (Anthropic managed). Quick vocabulary checks go through the Messages API, while lesson planning runs in Managed Agents. They want light answers for the first and thorough ones for the second.

The effort parameter sets how many tokens Claude spends, and this platform offers it in both APIs for one shared model list: Claude Fable 5.2, Claude Mythos 5.2, Claude Fable 5.1, Claude Mythos 5.1, Claude Fable 5, Claude Mythos 5, Claude Opus 5.6, Claude Opus 5.5, Claude Opus 5, Claude Opus 4.8, Claude Opus 4.7, Claude Opus 4.6, Claude Opus 4.5, Claude Sonnet 5.6, Claude Sonnet 5.5, Claude Sonnet 5, Claude Sonnet 4.6 and Claude Haiku 5.5.

Vocabulary requests set `output_config.effort` to `low`. The planner gets a higher `effort` on the agent's model object.